The `auth_time` claim answers the question of when a person last signed in to Claude. An app that uses signing in with Claude (beta) reads this claim to judge how recent that sign-in was. It matters because two authorization request parameters that a developer might reach for, `prompt=login` and `max_age`, don't make the person sign in to Claude again. Sending either of them is no guarantee of a fresh sign-in, so `auth_time` is the value to inspect.